**Measuring a Claude API request before creating a Message**

A developer who wants to know the size of a Message in tokens does not have to create that Message first. Suppose the input holds a document, two images, and a few tool definitions: all of these can be included in the count. The Claude API feature for this job is the Token Count API, which is called by sending a POST request to `/v1/messages/count_tokens`. It returns the token total as `input_tokens` and leaves the Message uncreated.